**Troubleshooting: "streaming is required for operations that may take longer than 10 minutes" (Anthropic Go SDK)**

*Symptom.* A call to `client.Messages.New()` in Go returns this error:

```
streaming is required for operations that may take longer than 10 minutes
```

*Cause.* The message comes from the SDK itself, and the request was never sent to the Claude API. Before a non-streaming Messages request goes out, the Go SDK looks at `MaxTokens` and estimates how long the response could take. An estimate above 10 minutes stops the request.

*Background.* A large `MaxTokens` without streaming is risky. Some networks drop connections that sit idle for a while, and the request can then fail or time out with no response from Anthropic. Longer-running work is better suited to the streaming Messages API.

*Recommended fix.* Replace the call with `client.Messages.NewStreaming()`.

*Alternative fix.* Pass `option.WithRequestTimeout()` directly to the client or to the request. Every non-zero duration suppresses the error, so pick one that gives the response enough time to finish. The exposure to idle connection drops remains.

*A fix that does not work.* Wrapping the call in a context built with `context.WithTimeout` leaves the error in place, however long the deadline is.

*Follow-up symptom.* A request with a long timeout still ends at 10 minutes. The SDK's default HTTP client waits no more than 10 minutes for response headers, even when a request timeout is set. Supplying your own HTTP client along with the timeout allows a longer wait:

```go
client := anthropic.NewClient(
	option.WithRequestTimeout(20*time.Minute),
	option.WithHTTPClient(&http.Client{}),
)
```

The 20-minute value here is only an example; size it to the expected response.